Ravi runs a small script every time Claude Code finishes answering, so that the closing summary of each session lands in his team's chat channel. His script opens the saved conversation file, hunts for the last reply and breaks whenever his parsing guesses wrong.

Claude Code hooks had a direct route from version 2.1.47 (February 18, 2026). That release added a `last_assistant_message` field to the inputs of two hooks, Stop and SubagentStop. The field holds the final assistant response text, so a hook can read the answer from its own input instead of parsing transcript files. Ravi can drop the file-parsing step and have his Stop hook read `last_assistant_message`. A SubagentStop hook gets the same field. To confirm that his installation is 2.1.47 or later, he runs:

```
claude --version
```